**Create Plugin and Get Plugin (Claude Platform Organization API)**

Create Plugin and Get Plugin are two Plugin endpoints in the Claude Platform Organization API:

```
POST /v1/organizations/plugins
GET /v1/organizations/plugins/{plugin_id}
```

Create Plugin makes a Plugin that the organization owns, together with that Plugin's first version, and it does so by uploading the version's files. Get Plugin retrieves a Plugin using the ID placed in the path.